Reviewing a teammate's change to the simulation code, Tomasz realizes he does not know how the background workers in this project are put together. The project is the pyvar codebase at github.com/fibtecltd/pyvar, and he needs that picture before he can approve the change.

The skill `pyvar-arch-compute`, included in the Pyvar Arch Compute plugin in the Claude marketplace, covers how the pyvar compute workers are built. Its listing names three parts: the Numba Monte Carlo kernel, GARCH fitting with SciPy, and task dispatch with Celery.

The change Tomasz is reviewing touches the Monte Carlo kernel, which is one of those three named topics. He can add the plugin with the "Add to Claude" button on its listing to get the skill's architecture notes on the workers.